**Who approves a dangerous `rm` in a `-p` run or Agent SDK session**

A Claude Code `-p` run or Agent SDK session in `bypassPermissions` mode may try to remove a critical path such as `~`. The command is denied, unless a `PermissionRequest` hook allows it, in two situations: when you have provided nothing to handle permission decisions, and when `--permission-prompts none` is in effect. To have your own logic approve or reject such removals, provide one of the two handlers that Claude Code defers to by default, which are `--permission-prompt-tool` and the `canUseTool` callback.